The `not_available` installation setting does not reliably stop a plugin that sits in a Claude Tag Bundle, the object that loads plugins into Claude's Slack sessions. The plugin can go on loading, and the same is true when its settings limit it to a group of members. To stop it, remove it from every place it was added. Even then, a session already in progress might hold on to it. The Claude Tag API used for Bundle removals is in beta for Claude Enterprise organizations.